Capacity can be the reason a refusal reaches the client even though the Claude API was asked to retry it elsewhere. Under the server-side fallback beta, which moves refused requests to another model, the model in question may have been overloaded or rate limited. The developer can then call that model directly with the request, or get its rate limits raised. To recognize this case and learn which model it was, check whether the refusal's `recommended_model` names one.